**Listing RBAC role permissions on Claude Enterprise: where does the API key go?**

Anthropic's example request for the Claude API's List RBAC Role Permissions endpoint puts the key in the `Authorization` header as a bearer token. The header value is the word `Bearer`, a space, and then the key:

```bash
curl https://api.anthropic.com/v1/organizations/rbac_roles/$RBAC_ROLE_ID/permissions \
    -H 'anthropic-version: 2026-10-21' \
    -H "Authorization: Bearer $ANTHROPIC_API_KEY"
```

Keep the double quotes around `Authorization: Bearer $ANTHROPIC_API_KEY` so that the shell substitutes the variable's value. This endpoint returns the permissions granted by one role-based access control (RBAC) role, and it belongs to the RBAC Roles API, which is offered to Claude Enterprise organizations only.